**Can I slip something in between the summary and Claude's next reply?**

*Automatic compaction works nicely for my agent, but I'd love to re-add the last couple of messages word for word, plus a reminder about the task, right after the history gets summarized. Is there a hook?*

Yes, set `pause_after_compaction` to `true`. Threshold compaction in the Claude Messages API (beta header `compact-2026-01-12`) normally writes its summary and carries straight on with the response, since this parameter defaults to `false`. With it enabled, the API stops after generating the summary.

In Python, pass this argument to `client.beta.messages.create`:

```python
context_management={
    "edits": [{"type": "compact_20260112", "pause_after_compaction": True}]
}
```

During the pause you can add content blocks, such as recent messages you want preserved or instruction-oriented messages. You then send another request so the response continues.